Access to customer data by an Anthropic employee, under a permitted access reason, has a dedicated record in the Claude Compliance API activity feed at `GET /v1/compliance/activities`. The reason is one of `"incident_response"`, `"safety_review"` or `"unspecified"` and is reported in `reason_code`. The time of the access is reported as a date-time in `accessed_at`, an optional field that can be null. Records of this kind have the activity type `anthropic_access`.